**Q: Sandbox on, auto mode, Claude Code. A command needs a network host. How does it get access, and does that access stick?**

Claude can name the hosts that a sandboxed command needs on the command itself. Auto mode's classifier, the model that reviews actions instead of prompting you, evaluates the host list together with the command. If it approves, those hosts open for that single command only, so the access doesn't carry over to later commands.

Two settings shut this route off. When either `strictAllowlist` or `allowManagedDomainsOnly` is on, Claude Code refuses the host list attached to the command.